Dmitri inherited a Claude Code plugin from a contractor who pasted the API secret straight into the configuration. He wants to take it out without breaking the plugin for the warehouse staff who use it.

The MCP authentication reference in the plugin-dev toolkit (anthropics/claude-plugins-official), which covers Model Context Protocol servers, describes this migration. The header changes from `"Authorization": "Bearer sk-hardcoded-token"` to:

```json
{
  "headers": {
    "Authorization": "Bearer ${API_TOKEN}"
  }
}
```

It gives five steps:

1. Add the environment variable to the plugin README.
2. Update the configuration to use `${VAR}`.
3. Test with the variable set.
4. Remove the hardcoded value.
5. Commit the changes.

In this order, the variable is documented and tested before the old value is deleted and the change is committed.